Zero data retention can be kept in three ways when a Claude model requires 30-day retention and the Claude API rejects the call. An organization can use Enterprise Frontier Safeguards if it qualifies. For Claude Opus 5.6, it can check whether it can become eligible under legacy zero data retention (Legacy ZDR). It can also call a model with no data retention requirement, such as Claude Opus 5.5.